Adaeze writes grant applications for a wildlife charity. On Claude.ai she has drafted a skill with three sample requests, and she asks how Claude can check the skill fairly when Claude wrote it.

The skill-creator skill in Anthropic's anthropics/claude-plugins-official repository addresses this directly. Claude.ai has no subagents, so there is no parallel execution. For each test case, Claude is told to read the skill's SKILL.md and follow its instructions to complete the test prompt itself, one case at a time. Baseline runs are skipped; Claude simply uses the skill to complete the task as requested.

The skill admits this is less rigorous than independent subagents, since Claude wrote the skill, is also running it and has full context. It still calls the approach "a useful sanity check" and says the human review step, here Adaeze reading the outputs, compensates.